Halfway through a Claude Academy course, a product manager returns from vacation and notices lessons she doesn't recognize. Her teammate, who finished the same course last month, asks whether his completion badge still counts.

Both keep their work. When Anthropic updates a Claude Academy course, any quiz already passed remains passed. The product manager may find some new or changed lessons or quizzes to complete before her badge is issued, but she continues from her existing progress and never restarts from the beginning.

Her teammate's badge stays valid, since a course update never revokes a badge that was already earned. He has no need to redo the completed course unless Anthropic announces otherwise.